Marisol builds a browser-based tutoring app with live video, and she wants the tutor's page to pass small pieces of app data to the student's page. She would like to start from code that works instead of a blank file.

Anthropic's knowledge-work-plugins repository on GitHub has such an example. Its Zoom plugin, under `partner-built/zoom-plugin`, is a Claude plugin for planning, building and debugging Zoom integrations. Among its Video SDK Web examples is this file:

```
partner-built/zoom-plugin/skills/video-sdk/web/examples/command-channel.md
```

The file gives complete working code for custom command messaging between participants in a Zoom Video SDK session on Web. The mechanism is the command channel, which carries custom data between people in the same session. Marisol will find the setup order, functions for sending and receiving, the limits, an events reference and a comparison with the Linux and Windows native SDKs.